The Analytics API cost report for Claude Enterprise (`GET /v1/organizations/analytics/cost`, in beta) expresses amounts in cents, and they can include fractions of a cent. The amounts already include the organization's discount but may not match the invoice. Each call returns up to 1000 rows. When the response has `has_more` set to true, more rows remain, and the caller must keep paging or the totals will come up short.